**A ceiling and an early exit: how long Claude batch data stays stored**

When a developer sends requests to the Message Batches API, the answers are produced asynchronously and picked up later. Something has to hold the data during that gap. The prompts must be on the server when their turn comes, and the responses must remain there until the batch completes and the developer retrieves them. This unavoidable storage of inputs and outputs, together with a 29-day retention period, is the reason batch processing is not eligible for zero data retention (ZDR).

**The ceiling.** Request and response data is stored for at most 29 days, measured from batch creation. Consider a batch that needs a full 24 hours to process. It has used one day of the period by the time it finishes, which leaves about 28 days. Calculations should therefore start from `created_at` and ignore `ended_at`. After day 29, the results can no longer be downloaded.

**The early exit.** A developer who has already saved the results can remove the batch sooner:

```
DELETE /v1/messages/batches/{batch_id}
```

The state of the batch decides what is possible:

| Batch state | How to remove it |
| --- | --- |
| Processing finished an hour ago | Send the delete request |
| Processing finished two weeks ago | Send the delete request |
| Still in progress | Cancel first, then delete |

The first two rows match because deletion is permitted any time after processing, and the 29 days need not run out. The third row has an extra step, and it can involve a delay, since cancellation might not take immediate effect.